**`org_bulk_delete_initiated` (Claude API compliance activity)**

`org_bulk_delete_initiated` is an activity type in the compliance feed that the Claude API serves at `GET /v1/compliance/activities`. Its object name is `OrgBulkDeleteInitiated`, and it records that organization bulk deletion was initiated. Besides `actor`, the object lists the optional fields `type`, `id`, `created_at`, `organization_id` and `organization_uuid`; the two organization identifiers may also be null. The `type` field has the default value `org_bulk_delete_initiated`.